A ferry operator has one small group of administrators and several engineering groups whose names all start with `eng-`. Its developer wants those groups to decide access to timetable agents on a self-hosted Claude Managed Agents server. The `roles` list in the single sign-on issuer entry does this, with each item pairing a `group` with a `role`:

```yaml
roles:
  - group: cma-admins
    role: admin
  - group: "eng-*"
    role: developer
```

The pattern `"eng-*"` covers the engineering groups in one item, while `admin` should be mapped to exact group names such as `cma-admins`.

Check the identity provider before copying these entries. Providers such as Google and GitHub Actions sign tokens for all their customers under one issuer URL, so outsiders can get a token for your audience, and these entries aren't safe there.